**Self-Test: Four Exercises on the Go SDK's Beta Tool Runner**

The tool runner in the Anthropic Go SDK (beta) automates the loop in which Claude calls your Go functions. Try each exercise before reading its answer.

**1. Make `City` mandatory and tell Claude what it means.**

```go
City string `json:"city"`
```

*Answer:* Place a `jsonschema` tag after the `json` tag. It carries both the required marker and the description.

```go
City string `json:"city" jsonschema:"required,description=The city name"`
```

**2. Sort these settings into the right levels of `anthropic.BetaToolRunnerParams`: `MaxIterations`, `Model`, `Messages`, `MaxTokens`.**

*Answer:* Three of them belong one level down, inside `BetaMessageNewParams`. Only `MaxIterations` stays at the top.

```go
anthropic.BetaToolRunnerParams{
    BetaMessageNewParams: anthropic.BetaMessageNewParams{
        Model:     "claude-opus-5-6",
        MaxTokens: 16000,
        Messages:  messages,
    },
    MaxIterations: 5,
}
```

**3. Construct the `messages` value used above for the question "What's the weather in Paris?".**

*Answer:* The runner uses the Beta namespace, the SDK's types and helpers with `Beta` in their names, on the input side as well as the output side.

```go
messages := []anthropic.BetaMessageParam{
    anthropic.NewBetaUserMessage(anthropic.NewBetaTextBlock("What's the weather in Paris?")),
}
```

**4. After `message, err := runner.RunToCompletion(context.Background())`, how do you print Claude's words?**

*Answer:* Check `err` first. `message` is a `*BetaMessage` holding the final response, and the items in its `Content` are `BetaContentBlockUnion` values. Narrow each one with a type switch before reading `Text`, and name `BetaTextBlock` in the case, not `TextBlock`.

```go
for _, block := range message.Content {
    switch block := block.AsAny().(type) {
    case anthropic.BetaTextBlock:
        fmt.Println(block.Text)
    }
}
```